In the Model Context Protocol (MCP), a transport is the communication channel that carries messages between a client and a server. The messages themselves are JSON, and the transport determines how that JSON gets from one side to the other. More than one implementation is possible: HTTP requests can serve as an MCP transport, and so can WebSockets.